**When to choose streaming input**

Streaming input is the Claude Agent SDK mode for an application that holds a conversation with Claude, with a chat interface as the typical case. The alternative is a single-shot call, which passes one prompt string to `query()` and ends once Claude has answered. Streaming input is also the mode to use for attaching images to a message, for interrupting a response, and for switching the model or the permission mode while the session runs.